Claude Opus 5.6 (`claude-opus-5-6`) is the model Anthropic recommends as the starting point for summarizing legal documents with the Claude API. The reason is accuracy: a legal summary has to represent its document correctly. The recommendation comes with one alternative. If the documents are large enough or numerous enough that cost becomes a concern, a smaller model such as Claude Haiku 5.5 (`claude-haiku-5-5`) is worth trying.